**I grouped cost by my tag, got one more row than expected, and the amounts look 100x too big for dollars. What's the response shape?**

Both are expected. A Usage and Cost Analytics API cost report grouped by `tags.claude_apps[cost_code]` (with your tag key in place of `cost_code`) has a row for every tag value with usage or cost, and one additional row for usage that has no value. Amounts are in cents rather than dollars.

The tag value appears in each row's `group`:

```json
{ "tags": { "claude_apps": { "cost_code": "CC-4410" } } }
```

This grouping covers claude.ai projects along with tagged chats and Claude Code and Cowork sessions, and it is in beta for eligible Claude Enterprise organizations.